Why does a key need the Activity Feed's scope just to fetch a proof or a tile of hashes from the beta Access Transparency transparency log? The requirement covers the entire transparency log surface of the Compliance API, because part of that surface returns events in plaintext, as the canonical bytes of each one. The resource that holds those bytes is the entry bundle.